Web fetch (`web_fetch`) is available to Claude whenever it is listed in a Messages API request, but listing it does not mean that every prompt causes a retrieval. Supported models such as `claude-opus-5-6` leave the tool unused for general-knowledge questions and for open-ended questions that reference no specific page. Asked "What are best practices for REST API design?", Claude answers directly. The tool comes into play when a request points at a particular page or document, for example through a URL in the conversation.